**`pr/base` and `settings/repo_visibility`**

`pr/base` is a fact in Claude Approvals conditions that holds the branch a pull request targets. It can be compared with a branch pattern in single quotes. `settings/repo_visibility` holds the repository's visibility, which is `public`, `internal`, or `private`. Both are written on the left of a double-quoted condition in the policy file `.claude/approvals.yml`, for instance in a rule's `if` key.

```yaml
"pr/base = 'release/**'"
"settings/repo_visibility = public"
```